Matching the literal text `console.log(` with a regular expression means escaping its dot and its opening parenthesis with backslashes. The hookify plugin, which uses regex pattern matching for its rules and lives in the GitHub repository anthropics/claude-plugins-official, does this in one of its example rule files:

```yaml
name: warn-console-log
pattern: console\.log\(
```

These are two of the frontmatter lines from that example, the rule named `warn-console-log`, which warns when a `console.log` statement is being added.